The finance lead at a small legal-tech startup asks an engineer what each document-review run costs. The engineer is about to build a token counter that watches events and multiplies by prices copied into a config file.

For runs on Managed Agents (beta), that tool is unnecessary, because cost attribution is part of the API. A session is made of threads, one per running agent context, and each thread carries a cumulative `usage` object. The session and every thread both report `usage.list_cost`, which is the token cost at public list rates, calculated on the server. In Python:

```python
session_usage = client.beta.sessions.retrieve(session_id, betas=BETAS).usage
print(session_usage.list_cost)

for t in client.beta.sessions.threads.list(session_id, betas=BETAS):
    print(t.usage.list_cost)
```

The first figure answers finance's question for the whole run. The per-thread figures show where the money went. `BETAS` is the betas value passed on each call.